A developer following the README of Zoom's sample CRM app would have been pointed to a file called `.env.example`, while the file shipped in the repository was named `.env.sample`. The partner-built Zoom plugin for Claude, found in the anthropics/knowledge-work-plugins repository, noted this mismatch when its phone skill reviewed the CRM-Sample project at https://github.com/zoom/CRM-Sample, and recorded it in `crm-sample-validation.md`.